Piling several weak clues together yields an answer that sounds certain and isn't, so a vendor bill should be coded from the single strongest signal available. If the last eight bills from a vendor went to Materials and Supplies, the ninth almost certainly does too, which is why ledger history ranks first. Next come the purchase order with its job code, then the wording of the invoice lines, then any standing rule from the owner, valid until changed. With none of these, ask. This ranking is the order of evidence given to Claude by the ap-processor skill in Anthropic's small-business plugin.